**Worked Example: Iterating on a Design with the Pega Blueprint Connector**

This hypothetical example follows an analyst who wants an application for handling office equipment requests. She uses Claude with the connector for Pega Blueprint, an AI-powered application design tool. The connector gives Claude access to Blueprint's generation engine over MCP, so a plain-language idea can become a complete, build-ready design inside the same conversation.

**First turn.** The analyst writes, "I need an application in which employees request equipment and managers approve it." Claude calls the Blueprint tool, which produces a full design in a single step. That design includes personas, channels, supporting data objects, the stages of the case lifecycle, and the steps inside each stage.

**Second turn.** She asks for the approval stage to be split in two. This is a request to refine stages.

**Third turn.** She wants suppliers tracked as well, which means expanding the data model.

**Fourth turn.** She decides that the process should be organized around returns as well as requests. That is a reframing of the workflow.

All three kinds of change are possible in dialogue because generation takes just one tool call, which lets Claude regenerate the design as the discussion moves on.

Pega Blueprint's listing in the Claude marketplace claims that teams use Blueprint to get from initial concept to a working application far faster than traditional design approaches allow. The listing states this in general terms and attaches no figure to it.